**Setting the compaction threshold**

The compaction threshold is the conversation size, in tokens, above which a keep-tail compaction loop summarizes older turns and keeps the recent ones (Claude API beta, header `compact-2026-09-04`). Anthropic's Python example defines it as an ordinary constant in application code:

```python
# Set this near your real input budget. It is low here so a short conversation compacts.
COMPACT_AT_TOKENS = 2000
```

The figure 2000 exists so that the example's eight short questions about a recipe app can trigger compaction. A real application should choose a value close to its actual input budget.